Reusing Recipes before a task and learning reusable methods are the two aims of one skill in the CoSens plugin for Claude, where Recipes are described as learned from completed work. Claude is directed to pursue both aims with the CoSens RSI tools. The skill with this role is named workflow.